Claude Managed Agents lets a team take any agent it builds on the Claude Platform, Anthropic's API, and have Anthropic run it as a hosted service. Long-running sessions, scoped permissions and the audit trail are handled for the team. Anthropic's guide for the legal industry names platform and legal engineering teams as the primary users, and suggests that a Contract Review agent might handle NDA (non-disclosure agreement) triage across thousands of incoming agreements.